Should Priya put another 50% into her ads? She sells handmade ceramics online, her lead count is up, and she wants a yes or no before next month's budget is set.

In Anthropic's small-business plugin (anthropics/knowledge-work-plugins), the growth-pulse skill tells Claude to always check cost per lead against spend before recommending a budget change in either direction, up or down. Lead volume alone can mislead, since it may have risen only because spend rose. When cost per lead climbs along with spend, the channel is saturating, meaning it is running out of audience. For that case, the skill's gotchas file gives this example of a good answer, which holds the budget and fixes the creative first:

```
Paid-social volume is up but cost per lead rose from USD 31 to USD 68 as spend tripled.
That's saturation, not scale. Hold budget flat and fix creative before adding
more — another 50% of budget likely buys leads at USD 90.
```